Over one long chat, a man arranging care for his father asks Claude for small talk first, then a cost estimate, then advice on talking to his siblings. He would not want to be asked to reflect after every reply. Anthropic's discernment-nudge skill, in the anthropics/skills repository, has a "once per conversation" rule for its nudge, the 2-3 follow-up questions appended to a substantive answer. After offering it, Claude is told to stay silent on later turns even when a new answer would otherwise qualify, because repetition turns a light suggestion into nagging. The rule only limits repeats. If no nudge has been given yet, a qualifying answer on any turn, first or later, still gets one. The cost estimate on his second turn can therefore carry the nudge, and the sibling advice after it should not.